What ends Enterprise Frontier Safeguards (EFS) through a platform when the profile field `programs.efs` (C# and Go: `Programs.Efs`) stays filled because the customer is approved in two ways? The traffic move does. Picture a platform on Claude Platform that reroutes a customer's requests, removes its eligibility mark, retrieves the user profile and still sees a value. If the customer also applied directly and Anthropic said yes, the mark's removal leaves that second approval standing, namely the approval of the customer's own application.